**Supplying a Claude API key to a LlamaIndex image workflow**

No key appears in the constructor call `AnthropicMultiModal(max_tokens=300)` in the March 2024 Claude Cookbook notebook on LlamaIndex multi-modal use. The credential is provided earlier, through the process environment, and the LlamaIndex multi-modal object is built afterwards:

```python
import os
os.environ["ANTHROPIC_API_KEY"] = "YOUR Claude API KEY"

from llama_index.multi_modal_llms.anthropic import AnthropicMultiModal
anthropic_mm_llm = AnthropicMultiModal(max_tokens=300)
```

In this Python setup, the variable that must hold the Claude API key is named `ANTHROPIC_API_KEY`.